**Is there one place in the Compliance API where I can see everything people did in our organization? I mean logins, uploads, admin changes, all of it.**

Yes, that is the Activity Feed, which you read with `GET https://api.anthropic.com/v1/compliance/activities`. It records six kinds of activity across your organization: authentication, chat, file, project, administrative, and platform activity. A created chat, for example, shows up as an entry of type `claude_chat_created`, and an uploaded file as `claude_file_uploaded`.

Results come back in reverse chronological order. The first entry in the response is the most recent activity, and you move further into the past as you request later pages.